A `custom` tool entry on a Claude Managed Agents (beta) agent declares a tool that your own code runs. To wrap a Model Context Protocol (MCP) server, list the server's tools and declare each one as such an entry. The MCP `name`, `description` and `inputSchema` map one to one onto the custom tool's fields. In this Python function, `cast` hands the schema dictionary unchanged to the SDK's typed parameter:

```python
from typing import Any, cast
from anthropic.types.beta import BetaManagedAgentsCustomToolParams
from mcp import types


def to_custom_tool(tool: types.Tool) -> BetaManagedAgentsCustomToolParams:
    return {
        "type": "custom",
        "name": tool.name,
        "description": tool.description or tool.name,
        "input_schema": cast(Any, tool.inputSchema),
    }
```